**Decision guide: what to set up before using the code-review skill**

This guide covers the code-review skill in the Engineering plugin of Anthropic's repository anthropics/knowledge-work-plugins. It is run as `/code-review <PR URL or file path>`, where PR means pull request.

**Do you have any tools connected?** None is required, because standalone mode always works. Paste a diff, supply a PR URL or point to files. The skill then calls for a security audit covering the OWASP top 10, injection and auth, a performance review covering N+1, memory leaks and complexity, correctness checks on edge cases, error handling and race conditions, and style checks on naming, structure and readability. Suggestions are meant to be actionable and to come with code examples.

**Are you unsure what to pass?** The argument hint reads `<PR URL, diff, or file path>`. When the command arrives without a specific file or URL, Claude is instructed to ask what to review.

**Must the change be compared with its requirements?** Connect a project tracker, shown in the skill as `~~project tracker`. With it, the skill verifies that the PR addresses the stated requirements and links findings to related tickets.

**Does your team keep its own conventions?** Connect a knowledge base, shown as `~~knowledge base`. The changes are then checked against team coding standards and style guides.

**What outcome should you expect?** The report closes with a Verdict section, which holds Approve, Request Changes or Needs Discussion.